The same prompt can be covered by zero data retention in one place and uncovered in another. Sent through the Claude Messages API with eligible features, by an organization that has the arrangement enabled, it is covered. Entered in playground, it is not, because playground is part of the Claude Console and all Console usage is excluded. That exclusion appears on Anthropic's list of what legacy zero data retention (Legacy ZDR) does not cover.